Tidying up a list of testers can cut off more than test traffic for a Linked billing app on Claude Platform (beta). Suppose the app is live, Anthropic is reviewing a change to it, and one person on the list approved a connection to a customer's organization. That connection can be among those that end, since all connections approved by a person end with one action: removing them as a test user.